Screening time is short for a developer whose meeting-notes app runs on the Claude API. Her grid of model, effort and thinking mixes is bigger than her quick screening run can hold, so she considers deleting whichever model is dearest on the price list.

In a measured latency search those mixes are configurations, and the screening is the quick first pass. When it can't hold them all, she puts off those with the highest measured cost and seconds per task. List price is never the test. She has measurements from the acceptance check, about twenty requests per configuration read for acceptance, tokens and seconds.

One entry per model is protected: each model at its default settings stays in the pass, so no model is left out whole.